A freelancer maintains a hotel-booking chatbot for one client and a tutoring app for another. His shell exports `ANTHROPIC_API_KEY` for the hotel project, so he unsets it by hand each time he runs a single command for the tutoring app. The `ant` CLI for the Claude API has a global flag, `--profile`, that picks a named profile for just the command it is attached to.

```bash
ant models list --profile tutoring
```

Here `tutoring` is the name of a profile he already has. With the latest version of `ant`, the flag takes precedence over both `ANTHROPIC_API_KEY` and `ANTHROPIC_AUTH_TOKEN`, so the exported variable can stay in place. That precedence is tied to the latest version, so he should be running it before he relies on the behavior.